Dmitri freelances on a Unity app for remote music lessons. His code stops at the call that enters the video room, and he wants to know how to turn on sound and picture for teacher and pupil. In the Unity Session Join Pattern from the Zoom plugin's video-sdk skill (anthropics/knowledge-work-plugins repository), joining a Zoom Video SDK session and starting media are separate calls. Media starts through helper objects, which the code obtains from `zoomSdk` after the `JoinSession` call.

```csharp
zoomSdk.JoinSession(sessionName, userName, token);

zoomSdk.GetAudioHelper().StartAudio();
zoomSdk.GetVideoHelper().StartVideo();
```

`GetAudioHelper()` supplies the object whose `StartAudio()` method starts audio, and `GetVideoHelper()` supplies the object whose `StartVideo()` method starts video. The example puts audio first and video second. To match the pattern, Dmitri adds both lines below his join call.